**Migration note: removing the spiffe-helper sidecar from a Python workload**

A Python workload that authenticates to the Claude API with a JWT-SVID (its signed SPIFFE identity token) can switch from the file method to a token provider. The file method is the shorter one, and it works in every Anthropic SDK language. The provider makes spiffe-helper unnecessary.

*Before.* spiffe-helper writes the token to `/var/run/secrets/anthropic.com/token`, and `ANTHROPIC_IDENTITY_TOKEN_FILE` holds that path. With `ANTHROPIC_FEDERATION_RULE_ID`, `ANTHROPIC_ORGANIZATION_ID`, `ANTHROPIC_SERVICE_ACCOUNT_ID` and `ANTHROPIC_WORKSPACE_ID` also set, the client takes no arguments:

```python
import anthropic

client = anthropic.Anthropic()
```

*After.* The py-spiffe library talks to the SPIFFE Workload API, and a function passes each fresh token to the SDK:

```python
import os
import anthropic
from anthropic import WorkloadIdentityCredentials
from spiffe import JwtSource

jwt_source = JwtSource()


def fetch_jwt_svid() -> str:
    return jwt_source.fetch_svid(audience={"https://api.anthropic.com"}).token


client = anthropic.Anthropic(
    credentials=WorkloadIdentityCredentials(
        identity_token_provider=fetch_jwt_svid,
        federation_rule_id=os.environ["ANTHROPIC_FEDERATION_RULE_ID"],
        organization_id=os.environ["ANTHROPIC_ORGANIZATION_ID"],
        service_account_id=os.environ["ANTHROPIC_SERVICE_ACCOUNT_ID"],
        workspace_id=os.environ.get("ANTHROPIC_WORKSPACE_ID"),
    ),
)
```

*What changes.* `JwtSource()` connects to the SPIRE Agent socket at `SPIFFE_ENDPOINT_SOCKET`, so the application itself now uses that socket. The `audience` argument takes a set of strings, which is why it is written in braces. The SDK invokes `fetch_jwt_svid` ahead of each token exchange, and the JWT-SVID it presents is therefore always unexpired.

*Other languages.* A provider depends on a Workload API client library in the application's language. Mature clients exist for Python (py-spiffe) and Go (go-spiffe). Java workloads cannot make this move, since the Java SDK accepts no token provider, and they keep the file.